Two minutes is how long a Zoom Cobrowse SDK session can be recovered after the customer refreshes the page; past that window, the session ends. To use the window, code in the `ZoomCobrowseSDK.init` callback reads the status from `session.getSessionInfo()` and chooses between rejoining with `session.join()` and starting fresh with `session.start({ sdkToken })`. The zoom-cobrowse-sdk skill in the partner-built Zoom plugin of anthropics/knowledge-work-plugins labels this pattern session recovery (auto-reconnect).

```javascript
const sessionInfo = session.getSessionInfo();
if (sessionInfo.sessionStatus === 'session_recoverable') {
  session.join();
} else {
  session.start({ sdkToken });
}
```